Under `include_inherited=true`, `limits[]` is a merged view of one rate limit group for a workspace in Claude's Rate Limits API (`/v1/organizations/workspaces/{workspace_id}/rate_limits`, an Admin API endpoint). It covers each limiter type, such as `requests_per_minute`, for which the organization has a value on that group, along with any type the workspace overrides. No type is repeated. A stored workspace override wins where one exists, and the organization's value fills in everywhere else. As a result, overridden and inherited values can sit side by side in the same entry.